Console-generated environment keys do not work against the Claude Platform on AWS endpoint. This matters for Managed Agents workers in self-hosted environments, which need AWS-based authentication on that Anthropic-operated service. A worker there authenticates with IAM/SigV4 or an AWS-Console API key plus the `AnthropicSelfHostedEnvironmentAccess` managed policy. An AWS-Console API key and a Console-generated environment key are different credentials, and only the first is accepted.